Coordinators, agents that list other agents as subagents, feel the effect of a pause on a self-hosted Claude Managed Agents server. When one of a coordinator's listed subagents is paused, new sessions of that coordinator are refused. The error is the one the paused agent's own new sessions get: status `400`, with `error.details.error_code` set to `agent_paused`.